Denise runs operations at a regional mortgage lender, and part of her week goes to keeping staff accounts and the branch chart current in the company's nCino Mortgage system. She already works with Claude and wonders whether it can take on that upkeep.

The Claude marketplace on claude.com lists a plugin for this job, called nCino Mortgage Admin MCP. Its tagline reads "Manage nCino Mortgage users with Claude." The plugin covers two areas: the users in nCino Mortgage and the org structure that they belong to, both managed directly from Claude. Its intended users are administrators, which matches Denise's role. To get started, she opens the plugin's marketplace page and selects "Add to Claude," which opens in a new tab.